**No lawyer on staff. Where does use-case-triage send me to find one?**

To your professional regulator's referral service, which the skill calls "the fastest starting point." The use-case-triage skill in the ai-governance-legal plugin (anthropics/claude-for-legal) gives this pointer to non-lawyer users at its attorney-review gates, before an APPROVED or NOT APPROVED classification of an AI use case. It applies to anyone who needs an attorney, solicitor, barrister or other authorised legal professional, and it names these bodies:

- in the US, the state bar;
- in England & Wales, the SRA or the Bar Standards Board;
- in Scotland, NI, Ireland, Canada or Australia, the Law Society;
- elsewhere, your jurisdiction's equivalent.